An MCP tool can stand in for web fetch in Claude Desktop on 3P when it takes the page's address in an argument named `url` and returns the page as text. The administrator tells the app which tool to use by writing the tool's name as a string in the server's `managedMcpServers` entry, under `replacesBuiltinTools.WebFetch`. With no value there, Claude Desktop continues to use its own fetch. The tool name `read_url` below is illustrative.

```json
"replacesBuiltinTools": { "WebFetch": "read_url" }
```